**Effort change plus a text instruction, back to back: rejected?**

*I append an effort-only system message after an ordinary assistant reply and it works. Adding a second system message with text right beside it gives a 400. Why?*

The Claude Messages API evaluates consecutive `system` messages as a group. Alone, a `role: "system"` message with empty `content` that only sets `output_config.effort` (per-message effort, in beta) may follow any turn, as long as it goes after everything already sent. Put it next to a system message that carries content, and both fall under the content rule: directly after a `user` turn or an `assistant` turn ending in a server tool result, then either ending `messages` or followed by an `assistant` turn. An ordinary assistant reply doesn't qualify, so move the pair after the next user turn.